**Placing a cache breakpoint at an inline tool**

To set a prompt cache breakpoint where a new tool is defined in a Claude conversation, pick a single location: the outer `tool_addition` block or the tool's definition. Marking the two together isn't allowed. Budget for it as well, because it uses up one of the breakpoints the request is limited to. Definitions set to `defer_loading: true` can't hold the marker at all. The field involved is `cache_control`, and these rules govern by-value definitions in the Messages API's `inline-tools-2026-09-15` beta.